Records with `"type": "deployment_run"` describe single trigger attempts of a scheduled deployment in Claude Managed Agents (beta). Each has an ID such as `drun_01abc124`, names its deployment in `deployment_id`, carries a `created_at` timestamp and identifies the agent with its version. The `trigger_context` object shows what triggered the attempt. An excerpt:

```json
"id": "drun_01abc124",
"deployment_id": "depl_01xyz",
"trigger_context": { "type": "schedule", "scheduled_at": "2026-05-09T00:00:00Z" },
"agent": { "type": "agent", "id": "agent_01ghi789", "version": 3 },
"created_at": "2026-05-09T00:00:01Z"
```